Domino Data Lab is a plugin listed in the Claude marketplace at claude.com/marketplace/plugins/dominodatalab. Its listing describes it as "Full Domino Data Lab platform support" for data science teams. The areas named are workspaces, jobs, model deployment, experiment tracking, GenAI tracing, Spark/Ray/Dask, and app deployment. The plugin shares its name with the platform it supports, and the listing page has an "Add to Claude" link.